"Does every file call need `.beta` now?" asks a developer adding an agent to a hiking-trail guide. The agent reads trail condition reports and writes weekend route suggestions, and the team prefers to limit beta calls to where they are needed.

For Claude Managed Agents (beta) file handling, upload and download also work on `client.files`. Only the session-scoped list call goes through the `beta` files namespace, and it does so solely to carry the `managed-agents-2026-04-01` header that `scope_id` filtering requires. That header is not added automatically, so it is passed in `betas`. A TypeScript mix looks like this:

```ts
for await (const f of client.beta.files.list({
  scope_id: session.id,
  betas: ["managed-agents-2026-04-01"],
})) {
  if (!f.downloadable) continue;
  const resp = await client.files.download(f.id);
}
```

The `scope_id` parameter is typed from `@anthropic-ai/sdk` 0.88.0 and Python `anthropic` 0.92.0 onward.